Claude Startups, Anthropic's program for founders building companies on Claude, gives its members several benefits. As announced on October 6, 2026, these include a year of the Claude Team plan, API credits, special offers on tools that help with running an AI-native company, and office hours with Anthropic's Applied AI team. Anthropic presented that list as partial, noting that there are more benefits.